**Decision guide: changing an agent in Claude Managed Agents**

Three questions come up whenever a stored agent configuration needs to change.

**Is it still the same agent?** Ask what you would call it. If it would carry the same `name`, update the existing agent with `POST /v1/agents/{id}`. A sharper system prompt or an additional tool is a tweak to the same agent. A different persona or purpose, such as a code reviewer alongside an existing support assistant, calls for creating a new agent. An update that alters something becomes the next integer version, counting up from 1; one that alters nothing simply returns the current version.

**Should the update carry `version`?** The field is optional, and the answer depends on who writes to the agent.

| Situation | Choice | Result |
|---|---|---|
| Interactive caller | Send `version` (>= 1), the recommended default | A mismatch with the current version returns 409; re-read and retry |
| Hand-rolled sync loop that owns the agent, like a CI script running `agents.update()` on checked-in definitions | Omit `version` | Applied unconditionally; the latest write silently replaces a concurrent one |

With `version` supplied, the 409 occurs even when the submitted fields match the stored ones. With it omitted, neither of two racing callers is told about the overwrite.

**Do you need to fix an old version?** That isn't possible, since history only grows. Send a new update containing the corrected values.